# `retrieve`, `delete` and `download` on `client.beta.skills.versions` (Anthropic Python SDK)

`retrieve`, `delete` and `download` on the beta resource `client.beta.skills.versions` share the signature `(version, *, skill_id)`. The bare `*` makes `skill_id` keyword-only, so it must be passed by name. In the Anthropic Python SDK, `retrieve` calls GET /v1/skills/{skill_id}/versions/{version} and returns a `BetaSkillVersion`. `delete` calls DELETE on that same path and returns a `BetaDeletedSkillVersion`. `download` calls GET /v1/skills/{skill_id}/versions/{version}/content and returns a `BinaryAPIResponse`.

```python
# client is the SDK client
info = client.beta.skills.versions.retrieve(version, skill_id=skill_id)
content = client.beta.skills.versions.download(version, skill_id=skill_id)
deleted = client.beta.skills.versions.delete(version, skill_id=skill_id)
```